Spending on a machine-parts catalog agent looks higher than its cap should allow. The agent runs a script that writes part descriptions by calling the Claude API with the company's own key, and nothing ever errors.

Here the setup is a `limited` cloud sandbox in Claude Managed Agents (beta), and the key belongs to the session's organization, the one that runs the session. The migration steps for such sandboxes leave that key in place, so the call can keep working. However, the agent's tool settings, approvals, and budget don't apply to calls that sandbox code makes with such a credential.

Move the call out even though it succeeds. If the agent needs each description during the session, make the call from a narrow custom tool that your application runs and whose input it checks. Otherwise run it from your own machine, CI, or servers. Then remove the key.